On Claude Platform on AWS, an organization's own AWS KMS key has to meet two Region rules before it can serve as a Workspace's customer-managed encryption key (CMEK): it is single-Region, and its Region matches the Workspace's. A key from an AWS account other than the Workspace's can be attached only through an update to an active Workspace. The key is identified by its ARN, and the ARN is the value of the Workspace's `external_key_id` field in the Claude API's beta `BetaWorkspace` object.